Someone who wants to explore a subject by adjusting visual controls, watching a preview panel change, and then copying a natural-language prompt with one click needs a small interactive tool that holds all of those pieces. The Claude marketplace lists a plugin that generates such tools as self-contained, single-file HTML explorers, which it calls playgrounds. Its name is Playground, and its listing is at claude.com/marketplace/plugins/playground.